The National Domestic Workers Alliance (NDWA) began work on Ask Aya, its Claude-based support tool, by consulting workers. It asked 1,000 of them what problem to solve and whether AI should be involved at all. In 2024, members of NDWA's home care council traveled to San Francisco to meet with technology companies. They brought their findings back to a national assembly, which ratified a set of core principles.